An IT architect at a retail chain has written a long internal guide on running Model Context Protocol (MCP) servers well. He wants an MCP community group to adopt it as the standard handbook for large companies.

The MCP Enterprise Interest Group is only a partial fit. Its core mandate is surfacing protocol-level requirements, and it does not maintain a general best-practices catalog. Governance and best-practice patterns may come up in its discussions, but the group documents them only where they reveal a gap in the protocol.

What the architect can do is pick out the parts of his guide that exist because MCP lacks something. The group gathers enterprise practitioners, captures such gaps as problem statements and structured recommendations, and channels them to the relevant Working Groups, which handle the specification work.